**Printing Claude spans from a Java app with no tracing yet**

Seeing spans for Anthropic SDK requests on the console requires the OpenTelemetry SDK and an exporter that prints them. A Java application that has not adopted the OpenTelemetry SDK gets both by extending its build with two artifacts from the `io.opentelemetry` group, looking up the newest version of each on Maven Central. The full coordinates are `io.opentelemetry:opentelemetry-sdk` and `io.opentelemetry:opentelemetry-exporter-logging`.